People who want to sign in to sites inside Claude Desktop on third-party (3P), the app whose model inference goes through an organization-configured provider, do so in a Browser pane. That pane is added once an admin has enabled the feature behind it, because the default state is off. The feature is the built-in browser, which Anthropic's changelog announced on Sep 17, 2026.